**Meltwater on the Claude marketplace: an overview**

Meltwater is one of the plugins on the Claude marketplace, with a listing at claude.com/marketplace/plugins/meltwater. The listing sums it up in one line: "Search and analyze billions of news articles and social posts".

The plugin is built around the Meltwater MCP server. That server acts as a connection between two sides. On one side are AI tools and workflows, and on the other is Meltwater's media and social intelligence, the body of news and social material that a user wants to search and analyze.

The marketplace listing names four kinds of work that the server supports. A user can search billions of news articles and social posts. A user can also pull live metrics, trends and sentiment. The third kind of work is generating Boolean queries, which are search expressions that combine terms with logical operators. The fourth is managing saved searches. All four are done through natural language, according to the listing, so a request is phrased in ordinary words.

One condition applies to all of these capabilities: the Meltwater MCP server requires an active Meltwater subscription. A person who finds the plugin on the Claude marketplace therefore needs a current subscription with Meltwater in order to use it.